Declaring a 21st strict tool pushes a request past what Claude Fable 5.2 accepts, and the API responds with a 400 error. The same request is far below the maximum of 256 strict tools on Claude Opus 5.6, so the failure may first appear after a migration. The cap of 20 belongs to a wider set of restrictions that are lower on Claude Fable 5.2 and should be checked against your requests: the schema complexity limits for structured outputs.